**To label the options of an MCP single-select enum, I just keep my `enum` array and add titles beside it, right?**

That is the legacy approach, which uses the non-standard `enumNames` property. Under SEP-1330, the Model Context Protocol (MCP) proposal created on 2025-08-11, the standards-compliant way is to replace the `enum` array with a `oneOf` array of objects, each carrying `const` (the value) and `title` (its display name). An untitled schema like this:

```json
{ "type": "string", "enum": ["lo", "hi"] }
```

becomes this titled one:

```json
{
  "type": "string",
  "oneOf": [
    { "const": "lo", "title": "Low priority" },
    { "const": "hi", "title": "High priority" }
  ]
}
```

The `enum` keyword is gone from the second version. SEP-1330 does not cover later protocol changes, which the current MCP specification documents.